The file `proposal_structure.md` is a reference document for the proposal-builder skill in Anthropic's Small Business plugin, kept in the GitHub repository anthropics/knowledge-work-plugins. It describes a fallback layout for customer proposals. The skill tells Claude to use the business owner's own proposal template whenever one exists, so the reference layout applies only when there is none. The same layout has a second job: it is what Claude should offer to save as a template for an owner who has never had one.